An advisor browsing saved portfolios in an analytics platform (BlackRock Advisor Center, for example) needs to see whose holdings an entry covers, what created it and which meeting prep it records. A three-part name answers those questions: household, then skill, then date.

```
"{Household Name} — Pre-Meeting {YYYY-MM-DD}"
```

A name such as "Henderson Family — Pre-Meeting 2026-06-24" follows the pattern. A newly built portfolio is stored under it as a saved household, and no earlier save is ever overwritten. This naming rule comes from `/pre-meeting`, the review-preparation skill in Anthropic's Claude for Financial Advisors plugin.